**Reference: four names that shape outbound traffic in self-hosted Claude Managed Agents**

An operator of self-hosted Claude Managed Agents runs the server, which sends model calls to an inference provider (the Claude API by default). The four names below affect what the server sends and where.

**`health.check_interval`** sets how often the server confirms with the Claude API that its credential for model calls is valid. Left unchanged, the server checks once at startup and again every 60 seconds. The check takes place when the Claude API is the inference provider, and it performs no inference.

**`ANTHROPIC_BASE_URL`** can name a proxy or a gateway. In that case the headers `anthropic-managed-agents-session-id`, `anthropic-managed-agents-agent-id`, and `anthropic-managed-agents-environment-id` arrive at that proxy or gateway. These headers accompany only model calls under the Claude API provider. The credential checks omit them, and the server never sends them under another inference provider.

**`inference.metadata.user_id`** supplies an identifier of your choosing for the request body field `metadata.user_id`, in place of the label `cma-server`. It has an effect only where the server sends that field: calls to the Claude API, to Microsoft Foundry, and to a model gateway that accepts the same requests as the Claude API.

**`mcp.allowed_hostnames`** decides whether the server contacts two kinds of token endpoint. One kind refreshes `mcp_oauth` vault credentials. The other kind is named by the OAuth authorization servers that you list for workload authorization grants. For both, the server connects only when the endpoint's host appears in `mcp.allowed_hostnames`.